**Adding several exchanges before one upload**

Several exchange accounts can be gathered before they are uploaded to Tres Finance, because each one is held in a pending queue once its credentials are in. Claude shows the queue so far and asks: "Would you like to **add another exchange** or **proceed to upload**?" A user who chooses another exchange returns to the first step of the exchange flow, EX-1, and the accounts already queued are kept. The tres-wallets-upload skill of the TRES Finance plugin for Claude Code defines this as step EX-4.